**Where Claude connects from when you add a server by URL**

Adding an MCP server by URL, whether on claude.ai or in the Claude desktop app, makes the connection originate on Anthropic's infrastructure and travel over the internet. The address therefore has to be reachable from outside the developer's machine, for example a public HTTPS URL or one provided by a tunnel. A server that answers `curl` perfectly well in a local terminal stays out of reach by this route if its only address is `localhost`.